April 20, 2026 was the retirement date for a Haiku model on the Claude API, after a deprecation notice that went out on February 19, 2026. Anthropic points affected developers to `claude-haiku-4-5-20251001` as the substitute. The retired model is Claude Haiku 3, so any request still carrying the ID `claude-3-haiku-20240307` fails and needs the newer ID.